**Lecture notes: which event holds the value you want in a Claude Messages API stream**

A streamed response spreads information across events, and some values appear more than once or describe content that is later dropped. Four cases show how to pick the right one.

1. *Token counts.* `message_delta` events report top-level changes to the final `Message`, and a stream has one or more of them. Their `usage` token counts are cumulative. If two such events showed counts of 40 and then 90, the figure to record is 90, not 130.

2. *The `input_transformations` array.* This field comes with the `thinking-binding-controls-2026-08-01` beta header. A request that sends the header finds the array on the `Message` object in `message_start`, the opening event.

3. *A server-side fallback.* The stream marks each model boundary with a `fallback` content block, delivered complete, with no `content_block_delta` events. When the fallback happens mid-stream on a request with the beta header above, the final `message_delta` carries `input_transformations` again, this time with the entries of the serving model.

4. *A block flagged as incomplete.* Resumable Messages are in beta. On a request that enables them, a `content_block_stop` event may include `incomplete: true`, which means the block will be missing from the final `content`. A handler must not parse that block's tool input, and it must not wait for the block's thinking signature.

Cases 2 and 4, and the repeated array in case 3, depend on a beta feature the request opted into. Case 1 applies to every stream.